**Leave the older helper in place**

A grant writer's Claude sessions work normally, but a download message appears when she tries to import from claude.ai. Her nonprofit's volunteer technician proposes deleting the app's old helper program to force a clean start.

He should not remove it. Claude Desktop on third-party (3P) downloads the Claude CLI binary, its agent helper, from `downloads.claude.ai`. When that download fails and an earlier version is on the device, sessions in the Claude tab still run on that version, so the first sign of failure can be a message in the claude.ai import wizard. Conversations and tasks need the earlier version until the download succeeds.

One limit applies: in Claude Desktop 19.28495.1 or later, they run on an earlier version only if it is Claude Code 2.1.308 or later. To retry the download, she can start a new conversation or task.